The common-fixes table in the partner-built Zoom plugin (anthropics/knowledge-work-plugins) pairs each Zoom REST API symptom with something to check and a fix. Two rows cover authorization errors. For 401 Unauthorized, the table says to check token expiry and refresh the access token. For 403 Forbidden, it says to check scopes and add the required scopes in the app config.